Prospective students chat with a university admissions assistant that should search the school's whole web presence: the main site, the library, the departments. The developer has been copying full addresses from the browser bar, one per department.

For Claude's web search and web fetch tools, entries in `allowed_domains` or `blocked_domains` should be written without `http://` or `https://`, so `https://example.com` becomes `example.com`. That one entry also takes in subdomains automatically, `docs.example.com` included, and the long list collapses:

```json
{
  "type": "web_search_20250305",
  "name": "web_search",
  "allowed_domains": ["example.com"]
}
```

Naming a subdomain has the opposite effect and narrows the filter. An allow list holding only `docs.example.com` returns results from that subdomain alone, with nothing from the parent `example.com` or from a sibling like `api.example.com`. The developer should list a subdomain only when the assistant must stay within it.